**Keeping Google Cloud credentials out of Claude's commits**

A credentials file lands in the checked-out repository whenever the `google-github-actions/auth` step runs in a Claude Code GitHub Actions workflow for Google Cloud's Agent Platform. Since the Claude Code GitHub Action pushes commits, that file needs to be ignored by Git so it isn't committed. Every branch that Claude commits to should therefore have the exclusion in its own `.gitignore` file. The entry to add is:

```
gha-creds-*.json
```